AWS Transform, a plugin in the Claude plugin marketplace, does more than platform migrations such as SQL Server to Aurora. It also performs version upgrades. Three languages are covered, namely Java, Python, and Node.js, and the plugin upgrades the versions of AWS SDKs (software development kits) as well.